Mei, a data analyst, wants to sign in to a remote tool server from Claude Code. She pinned the sign-in to one port number, and today the attempt fails with a message that begins:

```text
OAuth callback port <port> is already in use — another process may be holding it.
```

When someone signs in to a remote MCP server with OAuth, Claude Code starts a local listener to receive the sign-in callback. If another process holds the port that the listener needs, the sign-in fails with this message. It mostly happens with a fixed callback port, set through the `MCP_OAUTH_CALLBACK_PORT` variable or `--callback-port`. Without a fixed port, Claude Code picks an available one. Mei's pinned port is the likely reason, so she finds the process holding it, stops it or waits for it to finish, and signs in again.